**Q: If a community skill shows up in the Legal Builder Hub, the plugin has already decided it's safe to use, right?**

No, that call stays with you. The Legal Builder Hub plugin in Anthropic's claude-for-legal repository does three things with every community skill: it shows you the skill raw before install, scans it for prompt-injection patterns, and evaluates it against the Legal Skill Design Framework. Those steps give you material to judge the skill by, and they stop short of a verdict. The README states the division of labor directly: "The plugin helps you find and evaluate; you decide what to trust."